**Keeping an agent from bypassing its MCP tools**

An agent connected to the Git MCP (Model Context Protocol) server could also reach the repository by running git commands in Bash. When the goal is for the work to go through MCP tools alone, four other tools are blocked: Bash, the subagent tool Agent (called Task before claude-agent-sdk 0.2), WebSearch and WebFetch. In the Claude Cookbook example for the Python Claude Agent SDK, this is done with one setting in `ClaudeAgentOptions`, the `disallowed_tools` list:

```python
disallowed_tools=["Bash", "Agent", "WebSearch", "WebFetch"]
```